**Archive a Memory Store on Claude Platform on AWS**

Claude Platform on AWS serves the beta Archive a Memory Store endpoint at `aws-external-anthropic.$AWS_REGION.api.aws`. The curl request is signed with SigV4 through `--aws-sigv4`, passes the access key pair with `--user`, adds the session token in `x-amz-security-token`, and names the workspace in `anthropic-workspace-id`. It archives the memory store (a named container for agent memories) given by `$MEMORY_STORE_ID`, which can't be undone.

```bash
curl https://aws-external-anthropic.$AWS_REGION.api.aws/v1/memory_stores/$MEMORY_STORE_ID/archive \
    -X POST \
    -H 'anthropic-version: 2026-10-21' \
    -H 'anthropic-beta: agent-memory-2026-07-22' \
    --aws-sigv4 "aws:amz:$AWS_REGION:aws-external-anthropic" \
    --user "$AWS_ACCESS_KEY_ID:$AWS_SECRET_ACCESS_KEY" \
    -H "x-amz-security-token: $AWS_SESSION_TOKEN" \
    -H "anthropic-workspace-id: $ANTHROPIC_AWS_WORKSPACE_ID"
```